Check first, run second: an application that executes tools for Claude through the Claude API should keep that order on every call. When Claude asks for `search_database` with a set of arguments it generated, the code examines those arguments before the search starts and never passes them along unexamined. Earlier calls that arrived in good shape do not create an exception for later ones. Among the recommended tool use practices, this step is called validating inputs.